**Two engineers and a paused run**

*A conversation about a Claude Managed Agents session (beta) whose agent had started dynamic workflow runs, jobs that split work across threads.*

**Ines:** Both runs sent `workflow_run.status_idle`. Was that the budget or my interrupt?

**Tomas:** The event doesn't say. Look at the session's `stop_reason`. If it's `budget_reached`, the budget paused them.

**Ines:** It shows `requires_action`.

**Tomas:** Then use one of two other checks. Look for a `session.thread_status_idle` from one of the session's threads with `stop_reason` `budget_reached`, or compare the session's `usage.list_cost` with its budget.

**Ines:** The cost has reached the budget. But one run never sent `status_running` before going idle.

**Tomas:** That can happen. At the budget every open run pauses and stays open, and each one that isn't idle yet gets the idle event. If a model request already in flight starts a run during the pause, `workflow_run.status_idle` might be that run's first status event.

**Ines:** So I raise the budget and everything moves?

**Tomas:** Raise or remove it, and each run the budget paused gets `workflow_run.status_running`, even one with no thread at work. The session reports `running` again unless a call is waiting on our client. Runs can pause and resume repeatedly, with those events alternating.

**Ines:** What about a run my interrupt paused?

**Tomas:** Don't count on the budget change for that one. Send a `user.message` asking the agent to resume.

**Ines:** On another session at `budget_reached`, I raised the budget and only got another idle.

**Tomas:** Nothing paused at the budget was left waiting there: no run, no thread, no unread ending notice. A notice held by your interrupt isn't counted. In that case the update starts nothing, and a new `session.status_idle` arrives without `budget_reached`.